A consultant, Amara, helps a client whose staff use more than one Slack workspace. The client asks which workspace a given Bundle is attached to, and Amara wants to read the answer from Terraform output full of prefixed strings.

The field she needs is `slack_workspace_id`. In the `anthropic_beta_claude_tag_bundle_targets` data source of the Anthropic Terraform provider (public beta), this read-only String on each entry of `items` is the identifier of the Slack workspace the Bundle is attached to. It starts with `slws_`.

```hcl
output "workspace_ids" {
  value = [for t in data.anthropic_beta_claude_tag_bundle_targets.example.items : t.slack_workspace_id]
}
```

The prefix keeps it distinct from neighboring values: `slack_channel_id` starts with `slch_`, the Bundle Target's `id` with `btgt_`, and the Bundle's own identifier, passed as `bundle_id`, with `capp_`.